Explicit tool instructions in the prompt are a way to increase tool use on Claude Sonnet 5. The prompt should tell the model when a tool applies and how to use it properly. Web search is a typical case: if Claude Sonnet 5 has web search tools available and leaves them unused, the developer writes a clear description of why the model should search and how it should go about it.